**Q: On Windows I put the Claude Code settings JSON in the registry under `HKEY_CURRENT_USER`, but users never get the Claude for Government gateway sign-in. What did I miss?**

The registry hive is the problem: a value under `HKEY_CURRENT_USER` does not turn on gateway sign-in. Claude Code's managed settings for Claude for Government, where Claude Code is in early access, have two valid Windows locations. Use one per device.

The file option is `C:\Program Files\ClaudeCode\managed-settings.json`. The machine policy option is a `REG_SZ` value named `Settings` under `HKLM\SOFTWARE\Policies\ClaudeCode`, and that single value holds the whole JSON document, including `forceLoginMethod`, `forceLoginGatewayUrl`, and the `env` block. After moving the settings to one of these locations, exit and restart Claude Code if it was already running.